Staging runs on a lone server with Docker Compose and production runs on Kubernetes with Helm at a home-cleaning booking service. The images for Claude's link to the scheduling tools now sit in the company registry, yet neither environment has been told to pull from it.

The MCP tunnel stack in Claude Enterprise takes the addresses in a different place for each tool. For staging, the developer sets two variables in `.env`: `PROXY_IMAGE` and `TUNNEL_CLIENT_IMAGE`. For production, the Helm values need the registry's pull Secret listed under `imagePullSecrets`, plus a `repository` value under both `gateway.image` and `tunnel.client.image`. Setting `repository` alone lets the chart's digests apply. Images that were built for a forward proxy are the exception on Helm, and they need `digest` as well.